**Q: Which browser and OS combinations get WebRTC video in the Zoom Meeting SDK for Web?**

Chrome has the widest coverage: WebRTC video works in Chrome on Windows, macOS, Android, iOS and ChromeOS. Edge is listed for Windows. Safari is listed for macOS and for iOS, where WebKit-based browsers are covered. Firefox does not support WebRTC video in this SDK.

Android comes with a caveat, since some device models have specific limitations caused by hardware variations. These details are from the browser support reference in the Meeting SDK skill of the Zoom plugin, a partner-built Claude plugin in the anthropics/knowledge-work-plugins repository.